Roughly a month after logging in, a user of Claude Desktop on 3P with `inferenceProvider` set to `anthropic` gets a request from the app to log in once more. In the meantime the app stores the login on the device in encrypted form and refreshes it when required, with no API key created (only versions earlier than 3.1623.0 created one). This is the normal renewal behavior of the browser-based Claude Console sign-in.